At a logistics firm that uses Claude through Microsoft Foundry, Ingrid is writing a runbook step for retrieving the files of a skill version. She copied an `Authorization: Bearer` line from a direct Claude API script and wonders whether it belongs there.

The Microsoft Foundry form of the Download Skill Version Content endpoint (beta) sends the key in an `api-key` header instead. The host is built from the Foundry resource name, and the path begins with `/anthropic`:

```bash
curl https://$ANTHROPIC_FOUNDRY_RESOURCE.services.ai.azure.com/anthropic/v1/skills/$SKILL_ID/versions/$VERSION/content \
    -H 'anthropic-version: 2026-10-21' \
    -H "api-key: $ANTHROPIC_FOUNDRY_API_KEY"
```

Ingrid replaces the Bearer line with `api-key` and lists the variables an operator must set: `ANTHROPIC_FOUNDRY_RESOURCE`, `ANTHROPIC_FOUNDRY_API_KEY`, `SKILL_ID` and `VERSION`. The response is the skill version's content in a zip archive.